Of the 65,000 diffs, or code changes, that one company ships every week, 90% are seen by an AI reviewer. Three steps led to that result, by its CTO's account: beginning with a few small experiments, getting the best engineers to coach their colleagues, and pairing every task with the right Claude model. The company is Uber, and CTO Praveen Neppalli Naga gave this account on Office Hours with Boris Cherny, the interview series on claude.com.